Splitting on line breaks and trusting line two to be the category worked for a board game publisher's help desk script until a summary ran onto a second line. A sturdier approach has the prompt tell Claude Haiku 5.5 to wrap its one-sentence summary in `<summary>` tags and its label in `<intent>` tags. Anthropic's Python ticket routing example then extracts each part with the `re` library:

```python
import re

summary_match = re.search(
    r"<summary>(.*?)</summary>", summary_and_intent, re.DOTALL
)
summary = summary_match.group(1).strip() if summary_match else ""

intent_match = re.search(r"<intent>(.*?)</intent>", summary_and_intent, re.DOTALL)
intent = intent_match.group(1).strip() if intent_match else ""
```

`summary_and_intent` is the text from the Claude API response, and `re.DOTALL` lets a match span lines. A missing tag produces an empty string for that value. The publisher can then use `intent` alone to decide who gets the ticket.